**Decision guide: acting on a Westlaw Deep Research status response**

During a Westlaw Deep Research run, the CoCounsel Legal plugin's `cocounsel-legal:deep-research` skill has Claude call `legal_research_check_deep_research_status(conversation_id)`, where `conversation_id` identifies the research session. Each response leads to one of three actions.

**Is `is_terminal` true and the status 'complete'?** Fetch the report, passing the same identifier: `legal_research_get_deep_research_report(conversation_id)`. The `answer_text` field holds the report. It is the final output of the research lifecycle, so no more tool calls are needed afterward.

**Is the status 'failed'?** Stop. The response's `error_type` and `failure_reason` describe the problem, and Claude is told to pass their content on to the user in plain language while keeping the field names out of the message. The skill also lists information to share when the system fails: the support address cocounselsupport@tr.com, the subscription requirement, and the links to Thomson Reuters' privacy, terms and accessibility policies.

**Is it neither?** Wait and ask again. The length of the wait comes from `next_action_poll_backoff_ms`, a value expressed in milliseconds. One adjustment applies: if `percent_complete` shows the same value across two consecutive checks, the sleep is extended by 5 seconds.

| Response | Action |
|---|---|
| `is_terminal` true, status 'complete' | Fetch the report |
| Status 'failed' | Stop and explain the failure in plain language |
| Anything else | Sleep, then poll again |